**I'm new to Claude Code and I think I broke something in my configuration. Is there a way to start it up so I can work out what's wrong?**

Start it in safe mode, which is intended for troubleshooting a broken configuration. Set the environment variable `CLAUDE_CODE_SAFE_MODE` to `1` before launching:

```bash
export CLAUDE_CODE_SAFE_MODE=1
claude
```

If you launch with `--bg`, use the `--safe-mode` flag in place of the variable:

```bash
claude --bg --safe-mode
```

Keep in mind while diagnosing that safe mode doesn't switch everything off. Some managed configuration remains active.